How recent can a topic be before a Claude model's built-in knowledge becomes less dependable? Anthropic answers with a date through which that knowledge is at its most extensive and reliable, called the reliable knowledge cutoff. For Claude Fable 5.1 (`claude-fable-5-1` on the Claude API) it is June 2026. The model's training data cutoff lands in that same month, so the two values match.